Creating, retrieving, updating, and listing Claude Platform user profiles all return information about the open enforcement actions, the restrictions and bans that Anthropic has placed on an end customer's profile. Developers on Claude Platform on AWS should know that actions aren't always reported there. In each of those four response types, the information sits in a pair of fields on every profile, named `enforcement_status` and `enforcement_actions`.